If a Claude Design prototype still shows the old version of a component after the library changed in a release, a stale copy may be the reason. When a team's components were brought into Claude from its code, Claude holds a snapshot taken the last time they were synced. The fix is to sync the design system again following each release.